`BLAW__docket_search` and `BLAW__docket_visualize_search_results` are the two search tools of the Bloomberg Law plugin for Claude. Both appear among the 17 tools on the plugin's Claude marketplace listing. That listing says users can search across cases, parties, courts, judges, filings, and keywords in a collection of federal and state court dockets.